**Comparison: chat, wiki and project tracker queries in the search-strategy skill**

Each tool connected to Anthropic's enterprise-search plugin accepts queries in its own form, so the plugin's search-strategy skill gives Claude translation rules per source. Names beginning with `~~`, such as `~~chat`, are placeholders for whichever tool of that kind is connected.

The `~~chat` source keeps filters inside the query string. The `in:`, `after:` and `before:` filters pass through unchanged. Type filters are renamed, with `type:thread` written as `is:thread` and `type:file` as `has:file`. An author filter, `from:sarah`, either stays as it is or becomes `from:<@USERID>`.

```
query: "aurora in:#engineering after:2025-01-15"
```

The `~~knowledge base` source, the wiki, has two modes. Conceptual queries go to semantic search through `descriptive_query`, while exact terms go to keyword search through `query`. Escaped quotation marks around the terms request an exact phrase.

```
descriptive_query: "API migration timeline and decision rationale"
query: "\"API migration timeline\""
```

The `~~project tracker` source uses separate named parameters. A task search takes `text` and `workspace`, adds `completed: false` for status queries, and adds `assignee_any: "me"` for "my tasks" queries. A `type:milestone` filter becomes `resource_subtype: "milestone"`.

Two filters show the contrast between chat and the tracker:

| Enterprise filter | `~~chat` | `~~project tracker` |
|---|---|---|
| `from:sarah` | `from:sarah` or `from:<@USERID>` | `assignee_any` or `created_by_any` |
| `after:2025-01-01` | `after:2025-01-01` | `modified_on_after: "2025-01-01"` |